**Q: Project number came prefilled and there's no "Google Cloud Storage" choice in the EFS dialog. Bug?**

That depends on your platform. On Claude Models on Google Cloud (Anthropic managed), it is exactly what should happen: the **Connect storage** dialog for Enterprise Frontier Safeguards (EFS, in beta) skips the provider question and fills in the number of the project whose organization will use the bucket. Check that number. On that platform, a provider prompt or a project number that is missing or different tells you that you're in the wrong organization, and the fix is to open the Claude Console from that project.

On Claude Platform the dialog works differently: you select **Google Cloud Storage** as the provider yourself.